"Large codebase," as Anthropic uses the term in its May 14, 2026 article "How Claude Code works in large codebases," covers a wide range of deployments: monorepos with millions of lines, legacy systems built over decades, dozens of microservices in separate repositories, or any mix of these. The definition also takes in code written in languages that teams don't always connect with AI coding tools, such as C, C++, C#, Java and PHP. Anthropic adds that Claude Code does better in those cases than most teams expect, "particularly as of recent model releases."